An architecture firm's assistant launches building-energy simulations that finish minutes later while the chat goes on. The developer wants to trim long sessions to a summary plus the newest messages without orphaning a simulation.

Anthropic's keep-recent-turns example for threshold compaction (a Messages API beta) keeps three messages, the previous exchange and the current user message, behind the block that holds the summary. In Python:

```python
messages_after_compaction = [
    {"role": "assistant", "content": [compaction_block]}
] + preserved_messages
```

With async tools, two checks come first at every compaction:

- Was a call still running at the `compaction` block, meaning its latest `tool_result` before the block has `status: "running"`?
- Does one of the three messages contain a `tool_result` for a call made before them?

If either answer is yes, the calls need the original messages. Skip the rebuild, keep the existing list, append the response and continue the request.